A team knows which services share a database, which log lines are noisy and what happened last time. To give an agent such knowledge, Claude Code sets up a read-only team history store, seeded from `memory-seed/`, alongside an initially empty read-write notebook for the agent. Both memory stores are mounted into the session, and since attachment happens at session creation, a new session is required. This is Part 3 of Anthropic's Ship Your First Managed Agent workshop.